Which thinking setting should a new escape-room puzzle designer use? The developer has picked Claude Opus 4.6 to invent clue chains and check that each one is solvable. An older project of hers sets `type: "enabled"` with a `budget_tokens` number, and she is about to copy that block across.

She should leave it behind. When Claude Opus 4.6 launched on February 5, 2026, the configuration Anthropic recommended for it was adaptive thinking. On the Claude API it is written like this:

```
thinking: {type: "adaptive"}
```

The block she planned to reuse is called manual thinking, and it was deprecated for Opus 4.6 at the same launch. The adaptive form shown above names only the type and carries no `budget_tokens` value, so she has no token number to pick for each puzzle.